`--disable-userns` is the bubblewrap flag that Anthropic Sandbox Runtime (srt) falls back to on Linux when no seccomp helper is in the launch chain, either because `allowAllUnixSockets` is set or because no helper exists for the architecture. Bubblewrap is the tool srt uses for Linux sandboxing. The flag refuses creation of a new user namespace, failing with `ENOSPC` (`No space left on device`), and it refuses nothing else. Three conditions apply: bubblewrap 0.8.0 or later, not installed setuid, and `enableWeakerNestedSandbox` off. Where the flag cannot be used, nothing limits namespaces, and a warning is logged once per process.